**Fixed choices and lists in Ruby input schemas**

Some fields should accept only a few named values, like a temperature unit that is either Celsius or Fahrenheit. Others hold a list, like several preferred airlines. In an `Anthropic::BaseModel` schema from the Anthropic Ruby SDK, the first need is met by `Anthropic::EnumOf[...]` with the allowed values inside the brackets. The second is met by `Anthropic::ArrayOf[Type]`, which wraps any supported type, for example `Float` or `String`.

```ruby
optional :unit, Anthropic::EnumOf[:celsius, :fahrenheit], doc: "Temperature unit"
optional :preferred_airlines, Anthropic::ArrayOf[String], nil?: true
```